The Circleback connector, listed in the Claude marketplace, brings context from Circleback into Claude and provides nine tools. Its listing names them in this order: SearchMeetings, SearchTranscripts, GetTranscriptsForMeetings, ReadMeetings, FindProfiles, FindDomains, SearchCalendarEvents, SearchEmails and SearchSupportArticles. Five of the nine names begin with "Search", two begin with "Find", one begins with "Get" and one begins with "Read".